# Questions about Claude Code interface settings that apply only under a condition

Several Claude Code input settings depend on a mode, a renderer or an account. These answers name the condition for each.

**Why does the mouse wheel speed up when I scroll quickly?**
In fullscreen rendering, the flicker-free alt-screen renderer chosen with `/tui fullscreen`, Claude Code accelerates wheel scrolling during fast scrolls. The Boolean `wheelScrollAccelerationEnabled` controls this and is `true` by default. For the same scroll rate on every wheel notch, put this in any settings file:

```json
{
  "wheelScrollAccelerationEnabled": false
}
```

**I set `autoSubmit` to `true`. Why doesn't it change anything?**
Check `mode` in the same `voice` object. `autoSubmit` sends the prompt when you release the dictation key, and that applies in `"hold"` mode only. In `"tap"` mode the first tap begins recording and the second tap sends.

**What does dictation need before it works at all?**
It needs a claude.ai account and the `voice` setting turned on, since an unset `voice` means dictation is off. Running `/voice` has Claude Code write that object.

**My file says `"voiceEnabled": true`, yet dictation is off. What else decides it?**
`voiceEnabled`, deprecated since v2.1.92, gives way to `voice.enabled` whenever both are set, so look for `voice.enabled` set to `false`. The old key also turns dictation on only when you're logged in with a claude.ai account and your organization's policy allows voice.

**Why is my `"jj": "<Esc>"` entry in `vimInsertModeRemaps` inactive?**
The setting, which maps two-key INSERT-mode sequences to Escape, works only when `editorMode` is `"vim"`, and it belongs in user or managed settings.